**`BetaManagedAgentsDeployment`**

`BetaManagedAgentsDeployment` is the object type that the Claude API returns from Get Deployment, `GET /v1/deployments/{deployment_id}`, in the Managed Agents beta. The object describes one deployment: a configured instance of an agent that binds the agent to an environment, credentials, initial events and an optional schedule. In Anthropic's example 200 response, the object's `type` field has the value `"deployment"`.